**Declaring a JSON body and API version when updating Google project data controls**

The body that changes a Google Cloud project's `cmek` (customer-managed encryption key) or `storage` (customer-owned storage) control is JSON, and the request can also state an API version. In Anthropic's example for the Claude API's beta Update Google-Managed Project Data Controls endpoint, `POST /v1/organizations/providers/google/projects/{project_number}/data_controls`, these two things are expressed with the header lines below. The JSON format goes in `Content-Type`, and the date `2026-10-21` goes in the optional `anthropic-version` header.

```
Content-Type: application/json
anthropic-version: 2026-10-21
```